Handling an Airwallex billing invoice through Claude involves several operations, and each has a matching tool name. Creation maps to `create_billing_invoice`. Line items, the individual entries on an invoice, are covered by `add_billing_invoice_line_items`, `list_billing_invoice_line_items` and `delete_billing_invoice_line_items`. Finalizing maps to `finalize_billing_invoice`. These five tools are listed for the Airwallex plugin for Claude on its marketplace page.